A sailing school's coaching agent forgets which knots each student struggled with, so the developer appends notes to a text file and pastes them into every new conversation.

Claude Managed Agents treats memory as a resource in its own right. It has a defined shape, scoping rules and a lifecycle, and the developer designs the student notes around those three things instead of maintaining the text file. One extra condition applies here: the school runs the agent in a self-hosted sandbox, meaning one hosted on the school's own machine. In self-hosted sandboxes, memory stores involve three additional names: `ANTHROPIC_WORK_SECRET`, `memory_sync_interval` and `memory_sync_deletions`. The developer needs to account for all three when setting up memory stores on that machine.